**After asking for higher limits: who answers, and when you can ask again**

This morning, a developer at a podcast transcription and show-notes service asked for more capacity. An hour later she noticed she had forgotten a model, and she also isn't sure where the answer will arrive. The service uses Claude Models on Google Cloud (Anthropic managed), the Claude API run by Anthropic and reached through a Google Cloud project.

She used the **Request higher limits** form on the Claude Console **Rate limits** page. Anthropic Support reviews each submission and replies to the address entered in **Contact email**, so that is the inbox to watch.

An organization can send one request every 24 hours. The allowance belongs to the organization, so a colleague can't submit a second one in that period. She can send another form after 24 hours, with every model listed, or contact the account representative or sales.